The `claude_chat_sync_source_created` activity, returned by the Claude Compliance API endpoint `GET /v1/compliance/activities`, records that a sync source was connected for syncing external content into Claude chats. Three fields describe the new source. `claude_chat_sync_source_id` is the tagged ID of the chat-scoped sync source that was created. `provider` names the external provider behind it. `resource_descriptor` is a short identifier for the connected external resource; it is optional and can be null. The response object is called `ClaudeChatSyncSourceCreated`.